**Q: I've worked in compliance for years. When Salesforce talks about AI safeguards, which does it rank higher: model safety or customer obligations?**

Neither one outranks the other, according to Meir Amiel, Salesforce's President and Chief Trust and Infrastructure Officer. In an interview Anthropic published on December 18, 2026, he named two needs. One is safeguards against the most serious risks that come with frontier models. The other is protecting what customers are accountable for every day: the privacy of their data, their regulatory obligations, and their ability to run, audit, and attest to their own controls. "We didn't want to solve one problem by creating another," Amiel said. "The architecture has to deliver both at equal weight."